`Local sessions are not available.` is a 404 message from the Claude Compliance API's local session endpoints, the list endpoint included. It means that the endpoints for sessions on users' machines are themselves unavailable to your parent organization. The session ID plays no part in the response, and no customer-side key, scope, or setting changes it. The condition can be temporary.